**I'd like Claude Code to see lint errors after it changes code, and also fix them the way our team prefers. Do I need to pick between a hook and a skill?**

You can pair them, giving each one half of the job. A hook runs automatically at a lifecycle event, so set up a `PostToolUse` hook that runs your linter and sends the errors to Claude. That part fires without Claude choosing to run it.

The fixing needs judgment, which is where a skill comes in. A skill is a markdown file of instructions that Claude reads and applies. Write one such as `/fix-lint` that contains your own rules for resolving the errors the linter reports.